A volunteer inherits the code for a beekeeping club's question-and-answer bot and finds `claude-fable-5` in its settings. Everything still works. She wonders whether this is the newest model of its family or whether she has been handed something dated.

On Claude Platform, Claude Fable 5 is the legacy Fable model, and Claude Fable 5.2 is the current one. Legacy does not mean switched off: Claude Fable 5 remains available, which is why the bot keeps answering. Anthropic does advise developers to consider migrating to Claude Fable 5.2. Her practical step is to read the migration guide for moving from Claude Fable 5 to Claude Fable 5.2, which describes what changes, and then schedule the move while the bot continues to run.